In a multiagent Claude Managed Agents session, the `--web` flag of `ant beta:sessions connect` changes how much is visible. The browser viewer that it serves follows every thread of the session. Without the flag, Anthropic's `ant` CLI shows a terminal view limited to the primary thread. That thread includes the messages going from coordinator to subagent and from subagent to coordinator.

```sh
ant beta:sessions connect sesn_011CZkZAtmR3yMPDzynEDxu7 --web
```